**What is Shop by Razorpay, and what is it supposed to do with Claude?**

Shop by Razorpay is a listing on the Claude marketplace, and it is added through the "Add to Claude" link on its page. Razorpay states its purpose as "Enable Agentic Commerce across Diverse Set of Merchants in India from Product Discovery to Payments." Agentic commerce refers to an AI agent carrying out shopping steps on a person's behalf. The stated scope has two parts: the merchants are a varied group located in India, and the coverage runs from finding a product at the start through to paying for it at the end.